No software has to be installed on employees' devices for their Claude Enterprise conversations to become reviewable, and nothing is gathered apart from the requests the client was already sending to the Claude API. Anthropic records those requests on its servers as they arrive. The trade-off is scope: reviewers see requests to Claude and its responses, with file or network activity visible only where a tool call or tool result reveals it. On-device activity that stays off the API, including unsent local files, is absent. This is how the Compliance API captures local sessions.